A tool on a Python MCP server that returns a dict or JSON should spell out the full schema structure of the result in its docstring. More generally, each tool's docstring should be comprehensive and name the input and output types explicitly. These documentation requirements are part of the Quality Checklist in the Python MCP Server Implementation Guide, a file of the mcp-builder skill in the anthropics/skills repository, under Tool Configuration.